**Q: New to this. My MCP service is supposed to prove who it is with a private key instead of a secret. Which standard describes the signed token?**

RFC 7523 (https://datatracker.ietf.org/doc/html/rfc7523) specifies the format, which is called JWT Bearer Assertions. It is the recommended one of the two credential formats in the Model Context Protocol (MCP) OAuth Client Credentials extension; the other is a client ID and secret. Your client signs a JSON Web Token (JWT) with its private key and sends it to the authorization server as `client_assertion`, with `grant_type=client_credentials`. The server validates the signature using your client's registered public key and returns an access token. The TypeScript SDK offers `PrivateKeyJwtProvider` for this, and the Python SDK offers `PrivateKeyJWTOAuthProvider`. The extension is opt-in, and support varies by MCP client.